"Anthropic could not assume the verify role" can open the first `message` in `error.details.failed_checks` when you activate External Storage, a registered Amazon S3 bucket for Enterprise Frontier Safeguards (beta), through the Admin API. Check three things in order:

1. Look at your IAM role names. A new bucket whose roles have fixed names, such as `anthropic-efs-ingest`, fails this check. Delete that External Storage, register a new bucket name, and use Anthropic's setup file.
2. Otherwise, check that you created your setup from Anthropic's setup file.
3. Check whether an AWS organization policy is blocking Anthropic.